In a real estate chat app, Claude has started a slow market report, told the buyer so, and finished its reply. The buyer then types a new question. The developer needs to know whether to hold that question until the report arrives.

With async tools on the Claude Messages API, the answer depends on whether a late result is ready for the call marked `status: "running"`. If none is ready, send the user's message as usual, and the call stays running. If one is ready, put it before the user's text in the same message:

```json
{
  "role": "user",
  "content": [
    {"type": "tool_result", "tool_use_id": "toolu_01", "content": "Job 12 finished. Report saved."},
    {"type": "text", "text": "Which suburbs does it cover?"}
  ]
}
```

Claude Haiku 5.5 is an exception: send the result in its own request, then the user's text after Claude's response.